`history-import-status.json`, the per-user file in which Claude Desktop 4.16336.0 and later record the migration from a cloud provider to Claude Enterprise, has a location that depends on the platform:

* macOS: `~/Library/Application Support/Claude/`
* Linux: `~/.config/Claude/`
* Windows: `%APPDATA%\Claude\`
* Windows with Anthropic's MSIX installer: `%LOCALAPPDATA%\Packages\Claude_pzs8sxrjxfjjc\LocalCache\Roaming\Claude\`

An MSIX install has one exception. On computers where Claude moved its data out of the package, the file is in `%LOCALAPPDATA%\Claude-Data\claude_pzs8sxrjxfjjc\`.